Raj coordinates a construction firm's bids and reads updates on short breaks. Long paragraphs slow him down. Once he received a reply laid out exactly the way he likes, and he wishes every update looked like that and put the pressing bids first.

Claude Duet, a proactive agent, has memory, so it can become more tailored to Raj as he gives feedback and direction. He can do this in three ways. He can ask for visuals, such as a timeline or chart, when he wants to understand something quickly. He can reinforce a format: when he likes how a reply is organized, he asks for that format from now on. He can also share his priorities by saying what's urgent and why, and what can wait.